A 403 is what the Claude Tag gateway sample in anthropics/claude-tag-wif-gateway-sample returns to an agent from another organization, since its subject does not match the prefix in `organization_principals`; the connection check tests exactly this with its wrong-subject probe. That prefix entry also skips one reserved agent on purpose, so the agent cannot pick up the organization's services. Operators who add an organization entry must keep the exact pin for it: the connection check's reserved control agent.